**Worked example: an in-place C++11 → C++20 uplift**

Consider a hypothetical team moving a codebase from C++11 to C++20 by following Anthropic's article "How to prepare for AI-driven code modernization projects" (September 23, 2026). A same-stack version bump of this kind is called an uplift.

The codebase changes too quickly for a separate modernized copy to stay current. Transform and reimagine modernizations build the target beside the existing system and cut over at the end, but an uplift may also proceed in place on the live codebase while development continues. The team takes that route, which the article calls the usual choice in this situation and when a system cannot be down.

In Step 5, the team starts from the code modernization plugin, as the authors recommend, and uses Claude Code to develop a customized dynamic workflow. A trial on a small part of the code turns up a defect. The team corrects the workflow instead of patching each change. It wants confidence that, at scale, changes will meet the certificate (the conditions for correctness) almost everywhere and reviewers will be comfortable merging under the promotion policy (the agreed review path).

Mechanical, high-volume edits that the certificate fully checks go to a model like Sonnet, which the article describes as balancing cost and capability. Hard transformations and the adversarial reviews that verify correctness stay with more intelligent models. A change that fails the certificate can escalate to a more expensive model, and the team studies retry rates during the pilot because several cheap attempts can cost more than one expensive attempt.

For the run itself, the team adopts what Anthropic's forward deployed engineers have seen work. It partitions the code logically from the leaves inward, freezes and modernizes one partition at a time, and gates CI/CD so new commits cannot undo finished partitions.